**Why a Claude Code skill's subagent can come back with nothing useful**

A Claude Code skill that runs in its own subagent may finish with no meaningful output. One cause is a skill body that holds only guidance, for example "use these API conventions", and never states a job. The subagent receives those guidelines as its prompt and has nothing to act on. Only a skill that spells out what to do should carry `context: fork`, the frontmatter setting that runs it in a subagent.